**Unreadable values: `disableBypassPermissionsMode` and `deniedModels`**

`disableBypassPermissionsMode` shows how Claude Code treats a value it can't read in the JSON on the Enterprise Admin Console's **Claude Code** page:

```json
{ "permissions": { "disableBypassPermissionsMode": "allow" } }
```

For most switches and groups with an unreadable value, Claude Code applies the strictest value. Here, bypass permissions mode stays blocked for every developer until the administrator corrects it. A deny setting that isn't a list is handled differently: `"deniedModels": 5` denies nothing.